The owner of a ten-person print shop spends most of the day on the production floor and misses the team messages asking for her decision.

In Anthropic's Small Business plugin, the business-pulse skill has an Internal Signals section that searches Slack when it is connected. Claude looks for urgent threads carrying @mentions or urgency signals in owner-relevant channels, and for action items, meaning messages directed at the owner or tagged for follow-up. A shop that uses RingEx Chat gets the same role filled through `read_team_chat` when that connector is available: it surfaces posts with escalation keywords and threads needing the owner. The RingEx Chat connector covers chat only and holds no call data, so phone calls would not appear in this part of her report.